**A cleanup job resizes attachments in stored conversations and drops the oldest ones past a limit. Could that explain our lost thinking blocks?**

Yes. The Claude API's preserved-thinking check requires an unchanged history before each replayed thinking block. Dropping, downsizing or substituting a placeholder for an image or document in an earlier turn is the break `media_stripped` (kind `blocks_removed` or `blocks_modified`). In the request-diff script `prefix_diff.py` it appears as `content[j] (image) removed`.

Move the resizing to ingestion, so that the smaller version is what gets sent from the start. If a cap on media in user turns can't be avoided, strip deterministically down to cap-minus-headroom, meaning somewhat below the limit. Each time the conversation crosses the cap is still an edit, and you have to accept that.